**`usage.output_tokens` and `usage.output_tokens_details` side by side (Python SDK)**

`response.usage.output_tokens` gives the overall output count of a Claude API response. Next to it, `response.usage.output_tokens_details` holds `thinking_tokens`, the part of that output spent on thinking. Anthropic's Python inventory-agent example reads the first field directly and puts the second behind a guard, so `thinking_tokens` is accessed only when the details object is present on the response.

```python
output += response.usage.output_tokens
if details := response.usage.output_tokens_details:
    thinking += details.thinking_tokens
```